To have a Claude Managed Agents session start working toward a graded result, send it a description of the deliverable and a rubric, with an optional iteration cap. The echo that comes back on receipt includes an `outcome_id` and a `processed_at` timestamp. The event that does this in the beta is `user.define_outcome`, shown with the Python SDK for an existing `session` and an uploaded `rubric` file:

```python
client.beta.sessions.events.send(
    session_id=session.id,
    events=[
        {
            "type": "user.define_outcome",
            "description": "Build a DCF model for Costco in .xlsx",
            "rubric": {"type": "file", "file_id": rubric.id},
            "max_iterations": 5,
        }
    ],
)
```